**Reviewer's checklist for a memo from `/ip-legal:clearance`**

A lawyer who receives a triage memo from the `clearance` skill, the first-pass trademark check in the ip-legal plugin of Anthropic's claude-for-legal repository, can test it against the skill's own instructions to Claude.

**Does it pass the ten-second test?** The skill wants writing that is "Crisp, concrete, honest about scope." A reader should grasp three things in ten seconds: what the triage found, what it didn't find, and what must happen before the mark is adopted.

**Is it free of hedging?** Hedging prose is ruled out. Two fixed elements carry the job of limiting scope, namely the guardrail at the top and the "this skill does not conclude" line attached to likelihood of confusion.

**Does it avoid calling the mark clear?** A memo that declares a trademark clear has broken the rule the skill calls the loudest guardrail in the plugin. The skill never reaches that conclusion.

**Are dilution, trade dress and fame only flagged?** Trade dress, trademark dilution and famous-mark claims may appear as preliminary flags, with no evaluation beyond that. The skill gives a reason in the case of dilution: under the TDRA it requires a fame analysis, which the skill does not attempt.

**Who may see it?** The memo counts as internal research. Its contents are not for quoting to customers, counterparties or the press, and privilege attaches only if the work-product header at the top of the memo applies.